**Q: GitHub asks for a "source" when I add Claude Approvals as a required check. Is "any source" fine? We manage our branch rules through GitHub's API.**

Don't use it. With **any source** allowed, GitHub accepts a check named **Claude Approvals** from elsewhere, not only the one that the Claude app reports. Set the required check's source to the Claude app.

Through GitHub's API, you identify the source by the Claude app's ID, which is `1236702`. The field that holds it depends on the kind of rule:

- In a ruleset, put `1236702` in `integration_id`.
- In a branch protection rule, put `1236702` in `app_id`.

In GitHub's settings, the equivalent is selecting the Claude app that reported the check as its source.